Marisol teaches high school chemistry and does most of her lesson planning in Claude. Her sister is visiting next month, and Marisol wants to look for something live to see together without opening a separate ticket site and starting from scratch. She wonders whether she can do that browsing in the same place where she already works.

The StubHub plugin on the Claude marketplace is meant for this. Its listing, at claude.com/marketplace/plugins/stubhub, carries the tagline "Find tickets on the World's Largest Ticket Marketplace", which is the listing's own description of StubHub. The listing says that StubHub makes it easy to explore live events directly from Claude.

To get it, Marisol goes to claude.com/marketplace/plugins/stubhub and selects the "Add to Claude" button, a link that opens in a new tab.